**I just added the Wyndham plugin to Claude. What should I try typing first?**

The Wyndham Hotels and Resorts listing in the Claude marketplace offers sample prompts under "Try asking," including these:

- "Find a pet-friendly hotel near Great Smoky Mountains National Park under $175 per night."
- "Compare family-friendly hotels in Orlando with free breakfast and a pool."
- "Show me airport hotels near LAX for an early morning flight."
- "Which Wyndham hotel near a beach in Europe gives me the best value for 100,000 Wyndham Rewards points?"
- "Plan a New England road trip with Wyndham hotels along the route."

Each one is an ordinary sentence or question that names a place, and most add a price limit, an amenity or a travel need.